**Q: I'm a new grad student and I'm obsessed with one biological phenomenon, but I don't much care which cells or organism I use. Is that a legitimate way to frame a project?**

The Parameter Fixation Strategy reference in Anthropic's bio-research plugin treats it as one of four common strategic choices, called fixing the question. The phenomenon stays constant while the system (organism, tissue or cell type) and the tool (method) are free to change. The reference recommends it for a scientist who cares deeply about a biological phenomenon, and says it enables testing across systems while using the best tool for each one. Phase separation serves as its example: "I want to understand phase separation; I'll study it wherever it's clearest".